**Is there a Code w/ Claude 2026 talk about planning work as a team before handing it to Claude Code? What does it cover?**

Yes. The Code w/ Claude 2026 session titled "Measure twice, cut once: Closing the gap between AI intent and execution" covers two connected topics: agent orchestration, and collaborative planning done across a whole team. That orchestration and team-wide planning feed into Claude Code. The session treats improving what goes into Claude Code as a guardrail for code quality at the front of the process, and it pairs that with core code reviews as a guardrail downstream.